One `null` can stand for different things when it sits in the `comment` of a Security posture attestation read through the Compliance API, so the response includes a separate value that explains it. The schema has five such values: `available`, `unavailable`, `not_enabled`, `not_permitted` and `requires_organization_key`. More may be introduced, and code should read any unfamiliar one the way it reads `unavailable`. The field that carries the explanation is `comments_status`.